Ordinary tool use works for agents calling Claude's Messages API on Amazon Bedrock, but the agent infrastructure features do not come with it. A design that counts on programmatic tool calling, on Agent Skills, or on the MCP connector is counting on something that Claude in Amazon Bedrock does not offer on `bedrock-mantle`. Claude Managed Agents uses a different endpoint and falls outside this limitation list.